"Weekly field digest" is the Claude Managed Agents deployment in the Field monitor quickstart. Its YAML file has seven fields: `name`, `agent`, `environment_id`, `vault_ids`, `initial_events`, `schedule` and `budget`. The `agent` and `environment_id` values are relative file paths to the agent definition and the environment file. The first four fields read:

```yaml
name: Weekly field digest
agent: "./agent.md"
environment_id: "./environment.yaml"
vault_ids: []
```